The policy-monitor skill of the privacy-legal plugin (anthropics/claude-for-legal) designs its direct query mode to be fast. In that mode a user describes a proposed new practice and Claude checks it against the current privacy policy. If the description is vague, the skill tells Claude to ask one clarifying question before proceeding. It explicitly says not to run a long intake.